**Changing answers after regulatory-legal setup**

Anything answered during setup of the regulatory-legal plugin (from Anthropic's claude-for-legal repository) can be changed later. To go through every question again, a user runs `/regulatory-legal:cold-start-interview --redo`. Revisiting only one part takes `--redo <section>`, and confirming which integrations are connected takes `--check-integrations`. For a quick change, the user can open and edit the plain-text config by hand:

```
~/.claude/plugins/config/claude-for-legal/regulatory-legal/CLAUDE.md
```